**Decision guide: planning, reporting or cutting waste with TikTok Ads Skills by PaidSync.ai**

The TikTok Ads Skills by PaidSync.ai plugin in the Claude marketplace contains six skills: `tiktok-account-audit`, `tiktok-campaign-build`, `tiktok-creative-fatigue`, `tiktok-pixel-events-check`, `tiktok-results-recap` and `tiktok-wasted-spend`. This guide separates three of them by the situation each one fits, following the plugin's listing.

**The campaign does not exist yet.** Choose `tiktok-campaign-build`. A short brief is its starting point, and from that it plans a complete TikTok campaign. The plan sets out the objective, the optimisation event, the budget and the bid. It also lays out ad groups with their locations, audiences and placements, and ads whose text is counted to the limit.

**Someone needs an account of how a period went.** Choose `tiktok-results-recap`, which writes a plain recap of TikTok Ads results for a week, a month or any two periods. Cost, conversions, cost per result and return are reported against target and against the previous period, together with what moved and why.

**Money seems to be going out without coming back.** Choose `tiktok-wasted-spend`. Its job is to find TikTok ad spend that is not paying back. Examples of what it looks for are ad groups and ads that carry cost but have no conversions, a cost per result far above target, and placements and audiences that only buy cheap views.

Recap and wasted spend both measure cost per result against a target. The first is the choice when the goal is a written report on a period, and the second when the goal is locating the specific spend that fails to pay back.